`trigger` and `keep` are the main tuning values of the Claude API's `clear_tool_uses_20250919` edit (beta `context-management-2025-06-27`): `trigger` sets the context size past which old tool results are cleared, and `keep` sets how many recent ones survive. Good values depend on how large the agent's tool results are, how often it revisits them, and whether re-fetching is cheap. Changing them shifts the balance between working from notes and calling tools again, so several configurations should be tested on the agent's own workload.